Separate `<summary>` and `<intent>` tags make Claude's ticket classification response simple to parse. Each part has its own XML delimiters, so a regular expression can capture one without touching the other. In Python, where `summary_and_intent` is the response text:

```python
import re

summary_match = re.search(
    r"<summary>(.*?)</summary>", summary_and_intent, re.DOTALL
)
summary = summary_match.group(1).strip() if summary_match else ""
```

A matching pattern extracts the intent. The router can then act on each value independently, for instance choosing the ticket's assignee from the intent alone.